Moving a file to `/archive/2026_q1_formatting.md` inside a Claude Managed Agents memory store, the public-beta collection of text documents kept across sessions, is a rename. It fails with `409` `memory_path_conflict_error` when another memory already sits at that path, just as creating there would. The rename is done by giving `memories.update` the memory's ID and a new `path`, as in this Python SDK call:

```python
client.beta.memory_stores.memories.update(
    mem.id, memory_store_id=store.id, path="/archive/2026_q1_formatting.md"
)
```